**`anthropic-version` on enterprise and compliance endpoints**

The `anthropic-version` header belongs on every request to the following endpoints, just as it does in the rest of the Claude API:

- The Claude Enterprise endpoints of the Admin API, which cover user management and spend limits
- The Claude Enterprise Analytics API
- The Compliance API

The guides for these three sets of endpoints have shown the header since September 1, 2026.